An embedded verification check in Claude Code fires automatically as part of the producing skill, the skill that creates the work being checked. The check belongs to one specific workflow, and that workflow runs it without being asked. The simplest version is a one-line append to the producing skill's body. In Delba de Oliveira's July 22, 2026 article, the skill scaffold-component, which scaffolds a new React component, ends with this addition:

```
After creating the component file, run eslint on it and
address any errors before reporting completion.
```